The interrupt went out, yet the session still shows `running`. In Claude Managed Agents (beta), an open workflow run can cause that, since `user.interrupt` does not end such runs. Revoking Google Cloud access offers no shortcut on Claude Models on Google Cloud (Anthropic managed), as it leaves the agent active. Ask the agent to stop its runs by sending a `user.message`. During the same shutdown, consider whether any key could have been exposed, and have the issuing service rotate it if so.